**Following one job through the rate limits of Claude Managed Agents**

A single job on Claude Managed Agents (beta) touches several limits in turn. Tracing a report-writing job from setup to cleanup shows which limit governs each step. RPM means requests per minute, and the Managed Agents RPM limits are counted per organization.

*The job uploads a spreadsheet through the Files API.* No Managed Agents RPM limit applies. Files endpoints, like Skills endpoints, fall under the Claude API's standard tier-based rate limits.

*It retrieves its environment.* Environments form a group of their own, and it is the tightest: 60 RPM across all operations, reads included, with at most 5 concurrent. No other Managed Agents group lists a concurrency maximum.

*It creates a session.* Creates on Agents, Sessions and Vaults share a group capped at 300 RPM.

*The model works inside the session.* Inference is metered in tokens. It draws on the organization's ordinary ITPM and OTPM limits (input and output tokens per minute), even though the Managed Agents endpoint limits are kept separate from the Messages API token limits.

*The job checks on the session, then archives it.* These non-create calls land in the 600 RPM group, which is twice the allowance for creates.

| Step | Limit in force |
|---|---|
| File upload | Standard tier-based limits |
| Environment call | 60 RPM, 5 concurrent |
| Session create | 300 RPM |
| Model inference | Organization ITPM/OTPM |
| Session retrieve or archive | 600 RPM |

If every job makes one environment call and one session create, the environment group caps throughput at 60 jobs a minute, well before the create cap is reached.